**ToolError in version 2 of the MCP Python SDK**

`ToolError` is the exception an MCP tool should raise for each problem it can run into. Raising it stops the tool's function, sends the error message to Claude, and sets `isError`, the result field that marks a failed call, to true.

```python
from mcp.server.mcpserver.exceptions import ToolError

if response.status_code == 404:  # no room has this ID
    raise ToolError(
        f"No room has the ID {room_id}. "
        "Call find_available_rooms to look up the room's ID."
    )
```

Writing `return {"error": "..."}` is not a substitute. It delivers the text but leaves `isError` unset to true, so the failure looks like a successful answer.